A new principal investigator has finished sketching a project idea with Claude and now wants to examine what could go wrong. She asks what to have ready for the conversation.

In Anthropic's bio-research plugin, the step that follows problem ideation (Skill 1) is Skill 2, Risk Assessment and Assumption Analysis. It tells Claude to begin with Phase 1, Extract Project Assumptions, by asking the user for three things: the project summary from Skill 1, project timeline expectations, and what concerns the user most about the project. The summary covers the biological question, the technical approach and what is novel. Phase 1 is set at 10-15 minutes.

So the investigator should bring her Skill 1 summary, an estimate of how many months or years the work will take, and an honest statement of the assumption that worries her most.